# Troubleshooting: errors when regenerating an organization webhook signing secret

**Applies to:** the Claude API call `POST /v1/organizations/webhooks/{webhook_endpoint_id}/regenerate_signing_secret`, which gives an organization webhook endpoint a new secret for signing its deliveries. Organization webhook endpoints are a beta feature.

## Symptom: the request returns `404`

The status alone does not identify the cause, because two different conditions produce it on this API.

- **The beta header is missing.** Each request must carry `anthropic-beta: webhooks-2026-10-07`. Without that header, the Claude API responds with `404`, exactly as it would if this API did not exist. Check the header first, since it is under your control.
- **The feature is not on for your organization.** Anthropic switches organization webhook endpoints on one organization at a time. A request that has the right header still gets `404` until that has happened for yours.

Also confirm that your organization is eligible at all. If it has HIPAA readiness enabled, organization webhook endpoints are not available to it.

## Symptom: the request returns `403`

Open the response body and look at `error.details.error_code`, the field where this API places its specific error codes. The regenerate call has one such code, `sandbox_egress_restricted`, and it comes with HTTP status 403.

## Symptom: some other error status

The general HTTP errors of the Claude API can come back from any method, and this one is no exception.

## Before you send the call again

A call that succeeds ends the old secret immediately and shows the new one only in its own response. Be ready to record the value when you retry.